**Confirming that a Claude Code agent lost all its default repositories**

To establish from the Compliance API feed (`GET /v1/compliance/activities`) that an update removed every default repository from a Claude Code agent, make three checks on the activity. First, `updated_fields`, which names the configuration fields in the update, must contain "default_source_urls". Second, `omitted_source_url_count` must equal 0. Third, the URL array itself must have no entries. With all three true, an empty `default_source_urls` on the `ccr_agent_updated` activity means that all of the agent's default repositories were removed.